**What changed for AirOps engineers after they switched agent frameworks?**

AirOps went from its initial Claude Agent SDK prototype to production in weeks. CEO Alex Halliday said, "Time to quality went from 60 hours to 5 hours." By his account, previous orchestration frameworks were brittle: setup decisions sometimes required full refactors, and testing different configurations took enormous effort. Engineers also spent a lot of time rerouting LLM calls, updating schemas and dealing with orchestration configurations whenever they made changes. Halliday said the team now focuses on "output quality and the human-to-agent experience." Anthropic's case study adds that the reclaimed time goes to refining outputs and catching edge cases before customers hit them.